One tech lead at a virtual fitness studio owns both a browser client and an iPhone app, and each embeds Zoom meetings. To save effort, he considers gathering all the Meeting SDK release notes into one list and upgrading both from it.

The Zoom plugin's SDK Upgrade Workflow (in the anthropics/knowledge-work-plugins repository) rules that out in its first step. It calls a product and platform combination a "lane" and says to confirm the exact lane before collecting any releases. Lanes must not be mixed, and its own example is his case: Meeting SDK Web and Meeting SDK iOS must be treated separately.

He therefore has two lanes to handle. For each one, the workflow has him filter Zoom's changelog to that product and platform and collect releases only from that lane's RSS feed.